Shoppers browsing a used-bookstore kiosk see a short Claude-written blurb for each title. The developer wraps every blocking call in a hand-made thread, and discards the answer if the shopper walks away first.

The Anthropic Java SDK client is synchronous by default, but adding `async()` to the call chain turns that call into one that returns a `CompletableFuture`:

```java
MessageCreateParams params = MessageCreateParams.builder()
    .maxTokens(1024L)
    .addUserMessage("Write a two-sentence blurb for Moby-Dick")
    .model(Model.CLAUDE_OPUS_5_6)
    .build();

CompletableFuture<Message> message = client.async().messages().create(params);
```

Here `client` is the kiosk's existing `AnthropicClient`, and the hand-made thread is no longer needed. When the shopper leaves, the kiosk cancels the `message` future. On Java 9 or later, canceling a call's future also aborts its HTTP request and stops any retries. The SDK runs on Java 8 too, so check the kiosk's version before relying on that abort.